A developer who wants to manage an Anthropic organization from application code or a terminal can reach the Admin API through Anthropic's own tooling. In a terminal, the entry point is `ant beta:organization` in the `ant` CLI. In code, the language is not a constraint, since all Anthropic SDKs include the Admin API, provided the release dates from August 26, 2026 or later. There the methods are found under `client.beta.organization`.